A key or token need not be an environment variable for a Java client to find it, because the `anthropic.apiKey` and `anthropic.authToken` system properties count too. In the Anthropic Java SDK v3 (Claude API version `2026-10-21`), the search tries `ANTHROPIC_API_KEY` first, then `ANTHROPIC_AUTH_TOKEN`, `ANTHROPIC_PROFILE`, the workload identity federation variables and finally the active profile on disk. The first match wins, and having both a key and a token prints one warning to `System.err`. This search applies only when the builder has no credential set, and the method that performs it is `fromEnv()`:

```java
AnthropicOkHttpClient.builder().fromEnv().build();
```